A developer building a debugging console for a travel booking bot lets teammates type a field name and see its value on a Claude response. She considered re-parsing JSON by hand, because a field might be one that her Ruby library has no definition for.

That step is unnecessary with the Anthropic Ruby SDK. Every parameter and response object inherits from `Anthropic::Internal::Type::BaseModel`, which supports bracket access, `obj[:prop]`, for all fields, unknown ones included. Pattern matching of the form `obj => {prop: prop}` is also available, and it destructures known fields.

```ruby
anthropic = Anthropic::Client.new
message = anthropic.messages.create(
  max_tokens: 1024,
  messages: [{role: "user", content: "Hello, Claude"}],
  model: Anthropic::Model::CLAUDE_OPUS_5_6
)

puts(message[:content])         # bracket access
message => {content: content}   # destructures a known field
```

For names typed by teammates, brackets are the right choice because they also cover unknown fields.